A freelance translator has linked only her email and calendar. Nothing she has connected says where her business is based or what money she bills in.

For owners like her, the smb-onboard skill in Anthropic's Small Business plugin falls back on a single question. Normally the skill has Claude read country and currency from an accounting ledger or, failing that, a storefront. If neither is connected, or if the record that was read is missing a field, Claude is to ask during the interview: "Which country is the business in, and what currency do you invoice in?"

The third locale field, the financial year end, has its own condition. It defaults to the common convention of the country she names, but only after the owner confirms it. Claude is not to store the customary date for the translator's country until she has agreed that it applies to her business.